An agent built with Managed Agents on Claude Platform can retrieve webpages and PDFs by default, because the agent toolset already has web fetch turned on. Three settings are absent there: `max_uses`, `citations` and `cache_control`. A Messages API request works the other way: the developer has to list a `web_fetch` tool in `tools`. With the Python SDK:

```python
client = anthropic.Anthropic()

response = client.messages.create(
    model="claude-opus-5-6",
    max_tokens=4096,
    messages=[
        {
            "role": "user",
            "content": "Fetch the content at https://example.com/research-paper and extract the key findings.",
        }
    ],
    tools=[{"type": "web_fetch_20260318", "name": "web_fetch"}],
)
```